**Faster code searches on Windows**

Gareth maintains a large .NET codebase on a Windows workstation and uses Claude Code through Foundry. Claude searches file contents and file names constantly, and the pauses add up over a working day.

Updating helps. Claude Code 2.1.352 (December 17, 2026) improved the speed of Grep and Glob, Claude's search tools, on Windows by reusing one search process. The improvement included Bedrock, Vertex and Foundry, so his provider is covered.

If he prefers not to use the new behavior, he can opt out by setting this variable:

```
USE_BUILTIN_RIPGREP=0
```

The opt-out requires `rg` to be on his `PATH`, so he should confirm that it is there before setting the variable.